Preserved thinking's treatment of text on the Claude API has three tolerances. When a model with the check, such as Claude Mythos 5.2, receives replayed `thinking` blocks, the conversation comparison ignores string content versus a single text block, leading and trailing whitespace of a text block, and text blocks made only of whitespace. The tolerance ends at the edges: a change to interior whitespace counts as an edit and invalidates the thinking blocks that come after it.